Reviewing a pull request for a ski resort's guest assistant, a developer sees that the lift-status server's address was added to the agent definition while the tool list was left untouched. In Claude Managed Agents (beta), an agent that declares an MCP server in `mcp_servers` also lists an `mcp_toolset` entry in `tools`. Its `mcp_server_name` matches the server's `name`, and it can share the array with the `agent_toolset_20260401` entry. The body for `POST /v1/agents` (header `anthropic-beta: managed-agents-2026-04-01`) becomes:

```json
{
  "name": "MCP Agent",
  "model": "claude-opus-5-6",
  "mcp_servers": [
    { "type": "url", "name": "my-tools", "url": "https://my-mcp-server.example.com/sse" }
  ],
  "tools": [
    {
      "type": "agent_toolset_20260401",
      "default_config": { "permission_policy": { "type": "auto" } },
      "configs": [
        { "name": "web_fetch", "enabled": false },
        { "name": "web_search", "enabled": false }
      ]
    },
    { "type": "mcp_toolset", "mcp_server_name": "my-tools" }
  ]
}
```

Both web tools are off because the job does not need the web. Under the `auto` permission policy a call can pause for approval, and the answer is `deny` when nobody is watching the run.